Mei leads a platform team whose research agent plans with a large model and hands reading to small ones. The overall bill is known, but she has been asked how much goes to planning and how much to reading.

In a multiagent Managed Agents (beta) session, the threads give that split. The primary thread, the one whose `parent_thread_id` is None, belongs to the orchestrator. Every thread that has a parent is a worker. In Python:

```python
threads = list(client.beta.sessions.threads.list(session_id, betas=BETAS))
primary = next(t for t in threads if t.parent_thread_id is None)
workers = [t for t in threads if t.parent_thread_id is not None]
```

Each thread reports its own `usage.list_cost`, so she reads the primary's for planning and sums the workers' for reading. The same code runs on a solo-agent session, which has no child threads, so `workers` comes back empty. `BETAS` is the betas value passed on each call.